**Putting the session link in a Slack message or report**

The ID that a Claude Code cloud session stores in its environment begins with `cse_`, whereas the transcript URL on claude.ai expects `session_`. The prefix must be swapped before the link goes into a report file, a Slack message, or other output that isn't a commit or PR. Ask Claude to run the following, which rewrites the value of `CLAUDE_CODE_REMOTE_SESSION_ID`, and to use what it prints:

```bash
echo "https://claude.ai/code/${CLAUDE_CODE_REMOTE_SESSION_ID/#cse_/session_}"
```